An engineer reviewing test transcripts sees a run in which a teacher linked an algebra lesson, Claude read the page successfully, and the worksheets followed immediately. He wonders whether reading a complete published lesson makes a separate look at the standards unnecessary.

According to the math reference of the `k12-lesson-differentiation` skill in Anthropic's k12-teacher-skills repository, it does not. The reference states in bold: "Fetching the lesson completes Step 1 only — it does NOT replace standards grounding." After the fetch, Claude is told to continue to Step 2, "Ground in standards". The reference adds that skipping Step 2 after a URL fetch is the same critical failure as skipping it for an uploaded lesson. By that rule, the engineer should mark the run as a failure, exactly as he would if the teacher had attached the lesson as a file and the standards step had been left out.